`marketing-monday`, the weekly growth briefing skill in Anthropic's Small Business plugin, names four connections that usually matter when its inputs are merged. Sentiment sliding while revenue holds is the early warning that shows up in revenue two months out. A competitor's price move against a product whose margin is already thin is "a decision, not a note." Falling win rate with strong lead volume, plus review complaints about response time, is "one story told twice." A quiet-customer list growing alongside a new competitor location is "churn with a named cause."